**Two chat tags in one group-by. Still 31 days? It is for two project tags.**

No, the longest range drops to 3 days. In Claude Platform's usage and cost analytics API (beta), grouping by a chat and session tag, written `tags.claude_apps[<key>]`, uses the project tag grouping limits with two differences:

- Next to any other tag, project tags included, the request falls under the limits for grouping with another dimension, where the range is at most 3 days.
- Next to `claude_project_id`, `time_bucket_width` must be `1d` or not set.

This request hits the first difference:

```
group_by[]=tags.claude_apps[cost_code]&group_by[]=tags.claude_apps[team]
```

Request it in ranges of 3 days or less, because a request that breaks a grouping limit returns a `400` error.